More than 380 New Zealand community grant funders are collected in one free database that an AI can reach directly, so that it can look for suitable funders and write draft applications. The company behind it is All Too Human, and the plugin that provides the access appears among the Claude marketplace's plugins under the name Community Funding NZ.